**Preparing rules for a team that doesn't exist yet**

Fatima administers Claude Desktop for a consulting firm that is forming a new research team. She wants the team's permissions written down now and ranked above the general staff policy, although the group itself hasn't been created.

The Admin API's `desktop_config` document, the JSON form of the Enterprise Admin Console configuration, holds these rules in `group_settings`. That field is an object whose `entries` list contains the per-group permission policies. Each entry has a `group_id` and its own `config`. The list is in rank order, highest first, so Fatima places the research entry before the staff entry.

A `group_id` that matches no group is accepted, and the policy applies to nobody until a group with that ID exists. That lets her prepare early. It also means that a mistyped ID is accepted too, and that policy reaches no one.